**I'm new to Claude Code skills. Is there a way to get live info, like the current git status, into a skill without hoping Claude decides to fetch it?**

Use dynamic context injection. In the body of the skill's `SKILL.md`, write an exclamation mark followed by a shell command in backticks, following the pattern `` !`<command>` ``:

```markdown
Current state: !`git status --short`
```

Claude Code runs the command before the skill content is sent to Claude, and the command's output replaces the placeholder. Claude therefore receives the actual data, not the command itself.

Choose commands that succeed reliably, because a failed command aborts the entire skill invocation and Claude never sees the skill content. Skills synced from a claude.ai account follow separate rules for how Claude Code handles their body.